**I have `roles/claude.user` on our project. Shouldn't that be enough to open the Claude Console for Claude Models on Google Cloud (Anthropic managed)?**

It isn't enough. Google Cloud IAM decides who can open the Claude Console, and only one of the three predefined roles permits it: `roles/claude.admin`, granted on the project. Claude User lets you send messages, count tokens and manage workspace resources, but it doesn't include Console entry, and neither does the read-only `roles/claude.viewer`. Ask someone who can change the project's IAM policy to grant you Claude Admin. After that, click **Open Claude Console** on the Claude page in the Google Cloud console.